**Q: Someone told me Gamma served 17 million users with only 16 employees, and that Claude ran most of its AI features. Can that be accurate?**

Those figures match Anthropic's customer story on Gamma, the AI-powered presentation platform. At the time the story was written, Gamma's 16-person team supported 17 million users, and Claude powered well over half of Gamma's AI features. "Well over half" means most of the features but is not a claim about all of them. The headcount, user count and share of features all describe Gamma at that moment, so they should not be read as current numbers.